**Back to instructions** redisplays the access setup in Claude Platform's Verification Portal after linking a cloud account fails with “Couldn’t verify access”. Before you reach for it, give your cloud a minute to apply the setup and click **Try again**. Should verification still fail, the portal lists likely causes beneath the message. Work through them, and use **Back to instructions** whenever you need to look at the setup again.